**Torn between Claude Sonnet 5.6 and Claude Haiku 5.5. Where do they really differ on paper?**

They differ in price, thinking and knowledge cutoff. Claude Sonnet 5.6 costs $2 per million input tokens and $10 per million output tokens, while Claude Haiku 5.5 is priced from $0.10 input and $0.50 output; note that Haiku's figures are starting prices. Both use adaptive thinking, in which the model decides how much to think, steered by effort, and on Claude Sonnet 5.6 it is always on. The reliable knowledge cutoff is October 2026 for Claude Sonnet 5.6 and June 2026 for Claude Haiku 5.5.

The rest matches: a 1M-token context window, 128K max output on the synchronous Messages API, and a default effort of `medium` on the Claude API.